**Q: String matching is too crude for what I want. Can a listener in the claude-agent-sdk-demos email-agent ask a model to judge an email and hand back something I can branch on?**

Yes. A TypeScript listener in Anthropic's email-agent demo can call a subagent through `context.callAgent<T>(options)`, which sends a prompt and returns a structured response as `Promise<T>`. The options have the type `SubagentOptions`. They take a `prompt` string and a `schema`, a JSON Schema with `type: "object"`, a `properties` map and an optional `required` array of field names.

```typescript
const result = await context.callAgent<{ urgent: boolean }>({
  prompt: `Is this email urgent? Subject: ${email.subject}`,
  schema: {
    type: "object",
    properties: { urgent: { type: "boolean" } },
    required: ["urgent"]
  }
});
if (!result.urgent) return;
```